`sharepoint_search` and `sharepoint_folder_search` are read-only tools in the Microsoft 365 connector for Claude. The first searches SharePoint documents and pages, and the second finds SharePoint folders by name. For work or school accounts, both use the Microsoft Graph permissions `Sites.Read.All` and `Files.Read.All`. Site-specific permissioning with `*.Selected` permissions is not supported, because the underlying search is tenant-wide.